# Worked example: listing an MCP App that a plugin already uses

A small team runs a charting service. Its remote MCP server shows interactive charts, which makes it an MCP App: a remote MCP server that surfaces interactive UI. The team also has a plugin that points at this server, and it wants the server in Claude's Connectors Directory.

**Is a second submission needed?** One developer argues that the plugin already covers the server. The team submits the server anyway, because a connector listing gives its organization the server's details, the authentication configuration and a dashboard. The listing also lets the team pair the connector with the plugin.

**Which submission type?** MCP Apps have no separate route. They go through the developer portal as remote servers, and the submission has to include carousel screenshots for the listing.

**What does the team gather?**

| Listing material | The team's item |
|---|---|
| Documentation URL | `https://docs.example.com` |
| Privacy policy URL | `https://example.com/privacy` |
| Support contact | Its support address |
| Icon | Its product icon |
| Carousel screenshots | Four PNG images, each 1200px wide |

Every connector submission needs the first four rows. The screenshots are specific to MCP Apps, and the team's set meets the specification of 3–5 PNG images at least 1000px wide.

**Where does the submission start?** A team member opens claude.ai/directory/manage, selects **Submit new**, and picks **MCP connector**.